A request to reinstall, in place of a connection to Anthropic's download server, became Claude Desktop's response to a packaged file that can't be installed in certain third-party (3P) setups. This behavior arrived with v19.28495.1 on 2026-12-15. It was described for installs that meet two conditions: the install is an offline one, and the `disableAutoUpdates` setting is on.